A developer at an accounting software company is asked every month how many tokens the company used on Claude and what they cost. Until now she has added up token counts from her own request logs in a spreadsheet, and she doesn't trust the totals.

The Usage and Cost Analytics API reports both figures directly. It launched in beta on October 29, 2026, and requests need the `analytics-usage-cost-2026-08-24` beta header. Together, its two endpoints report token usage and cost:

```
/v1/organizations/analytics/usage
/v1/organizations/analytics/cost
```

The API covers Claude Console organizations and Claude Enterprise organizations alike, so it fits whichever kind her company has. She can build the monthly report from those two endpoints, sending the beta header with each call, and retire the spreadsheet.